**Running result: the `tool_result` that makes a call async**

A running result is a `tool_result` block with `"status": "running"`. In the Claude API, on a model that supports async tools, sending one as a call's first result makes that call async, so the tool's output can follow later:

```json
{
  "type": "tool_result",
  "tool_use_id": "toolu_01",
  "content": "Started job 12. The tests are still running.",
  "status": "running"
}
```

Only a call to a custom tool can be async. If Claude's response contains other calls, answer them in the same message, as usual.